**Q: Is an unrecognized field in the request body just a cosmetic issue for our proxy? It sits in front of a self-hosted Claude Managed Agents server, and I figured the worst case was losing a bit of metadata.**

The worst case is a full outage of model calls. The server puts `metadata.user_id` in the request body, and if your proxy or gateway rejects that field, every model call fails. Configure the proxy to accept it.

This risk exists on the three paths where the server sends the field: calls to the Claude API, calls to Microsoft Foundry, and calls to a model gateway that accepts the same requests as the Claude API. Calls to Amazon Bedrock, to Claude Models on Google Cloud (Google managed), and to gateways with another request format never include it.